An integration that reads plugins, connectors, or connector requests through Anthropic's Admin API can lose that access when the organization disables the Compliance API. The affected reads are those that rely on the scope `read:compliance_org_data`, which keys can't use for these resources during the off period. The loss is temporary: the reads work again once the Compliance API has been re-enabled.